After upgrading a horror podcast script assistant to `claude-opus-5-6`, its developer copies over the old list of backup models and gets a 400 error saying that an entry "is not a valid fallback target".

Under server-side fallback, the beta Claude API feature that retries a refused request on another model, the models that a requested model can fall back to appear in its `allowed_fallback_models` list. To see that list, retrieve the model while sending the `server-side-fallback` beta, such as `server-side-fallback-2026-07-01`:

```text
GET /v1/models/claude-opus-5-6
```

Then name models from `allowed_fallback_models` in the request's `fallbacks` field. The same error also appears when an entry names the requested model itself or a model that the developer can't access.